**The link to the tool's interface has vanished**

Sam wrote both an MCP server and the TypeScript Agent SDK app (v0.3.280 or later) that uses it. The server declares `ui.resourceUri` for a tool, but the tool's entry in `McpServerStatus` shows only this `_meta`:

```json
{ "ui": { "visibility": ["model", "app"] } }
```

He has spent an hour stepping through his app's parsing code, but the cause is in what the server sent. When `_meta.ui` holds only `visibility`, the server's `ui` object failed one of Claude Code's checks. To diagnose it, Sam compares the `_meta` in the server's `tools/list` response against each one:

1. Is `resourceUri` absent, or a string that starts with `ui://`?
2. Is `visibility` absent, or limited to `"model"` and `"app"`?
3. Is the whole `ui` object at most 4,096 characters when serialized as JSON?

Once all three pass, the `ui` object reaches his application unchanged.